Studying for an exam, Mei-Ling keeps mixing up the ways to spread a machine's cost over the years it is used. The journal-entry-prep skill in Anthropic's finance plugin sets out three depreciation methods. Straight-line is calculated as (Cost - Salvage) / Useful life, and the skill describes it as the most common method for financial reporting. In her practice problem, a $60,000 machine with $10,000 of salvage value and a five-year life gives $10,000 a year. Declining balance is an accelerated method that applies a fixed rate to the asset's net book value. Units of production is based on actual usage or output compared with the total expected, so the charge depends on how much the machine is used. Whichever method applies, the skill's typical entry debits depreciation/amortization expense and credits accumulated depreciation/amortization.